**Bounding how much Claude stores and reads from memory**

Two separate limits keep Claude's persistent notes manageable, one on storage and one on output. On the storage side, an application should monitor file sizes and stop any file from growing past a maximum it chooses. On the output side, it may return only a limited number of characters per read and leave Claude to fetch the rest in further requests. In the Claude API's client-side memory tool, the read is the `view` command and the paging mechanism is `view_range`. Both caps are enforced by the application's handler, which runs every file operation Claude requests.